Mei has installed the dependencies for Anthropic's spreadsheet sample app and has just created a key at console.anthropic.com. She is now reading through the project's code, looking for a place to paste it.

She can stop searching. The Excel Demo, an Electron desktop application built on the Claude Agent SDK, accepts an Anthropic API key in one of two ways. The first is to set an environment variable named `ANTHROPIC_API_KEY`. The alternative is to let the application ask, because the Excel Demo prompts for the key on first run.

Mei picks whichever suits her and then starts the app from the `excel-demo` folder:

```bash
npm start
```

With Bun, the command is `bun start`. The Excel Demo is meant for local development only, not for production deployment or use at scale.